A travel-booking agent runs several slow fare searches at once. Its developer sees a short label in Claude's output that seems to name one search, and starts writing code to match those labels to jobs.

That code isn't needed. With async tools on the Claude Messages API, the application answers a slow call with `status: "running"` and sends the real result later. The API adds short text to these results, and this text gives each async call a short reference. Only Claude uses the reference. It isn't the call's `id`, and the application neither sends nor parses it.

The application keeps its own record of running calls and identifies a call in a result through `tool_use_id`:

```json
{ "type": "tool_result", "tool_use_id": "toolu_01", "content": "Search 3: 14 fares found" }
```